**Q: Okay, so I've confirmed my model supports extended thinking and I've sorted out the budget. Feels like I'm done! Anything else on the Claude API side that could trip me up?**

A: You've handled two of the five documented areas. Extended thinking on the Claude API also has rules for interleaving, rules for how a turn is structured, and rules for caching. Having a supported model and a valid budget doesn't settle any of those three. Review them against your own design: read the turn structure rules before you finalize how your code assembles conversation turns, and read the caching rules if you depend on cached requests. All five topics (budget rules, model support, interleaving, turn structure and caching) are covered together in Anthropic's extended thinking reference.